An AWS customer who wants a Claude platform run by Anthropic itself should look at Claude Platform on AWS. One who prefers the partner-operated route should look at Amazon Bedrock. For Bedrock, a single preposition separates two sets of documentation: `bedrock-runtime` goes with "Claude on Amazon Bedrock", and `bedrock-mantle` goes with "Claude in Amazon Bedrock". Neither Bedrock title refers to Claude Platform on AWS, which has documentation of its own.